An internal analytics specialist has been asked to judge whether her company's AI usage is high or low. She has counts of chats and files but nothing to compare them against.

Anthropic's financial services guide to building autonomous AI agents gives figures for Norwegian Bank Investment Management (NBIM), manager of Norway's sovereign wealth fund. Within the first year of its Claude deployment, according to the guide, NBIM had more than 350,000 conversations in Claude, despite having only 700 users. Employees also created more than 65,000 projects and more than 172,000 files. The guide says this activity ran across the organization, from investment analysis to HR support. With the user count stated alongside the totals, the specialist can set her own numbers against an organization of known size over a known period.